**Q: Does PR Steward fix any CI failure? And what does it do about conflicts, rebase?**

For a failing check, PR Steward attempts a fix when the cause is in code that the GitHub pull request touches. That condition matters: don't count on it for a failure whose cause lies outside the code that your pull request touches. For a merge conflict, it attempts to merge the base branch in and resolve the conflicts, so the approach is a merge from the base branch. Both are attempts, and it pushes the resulting commits without asking first. PR Steward is in public beta on Claude Team and Enterprise plans.